**A pause, then the whole response at once: gateway buffering**

When a streaming test against an LLM gateway prints nothing for a moment and then delivers the full response in a single burst, the gateway is holding the response instead of passing it along as it arrives. This behavior is called buffering, and Claude Code stalls behind a gateway that does it. A passing test looks different in the terminal, with `data:` lines appearing one after another while the response streams.